Long annual reports take a while to start appearing in a nonprofit's drafting tool, so its engineer wants Claude's save-document arguments delivered as they are written. She worries that her existing stream reader will need a rewrite.

It will not. Fine-grained tool streaming, enabled by setting `eager_input_streaming` to `true` on a user-defined tool in a streaming Messages API request, follows the same accumulation contract as standard tool streaming. Her loop still starts an empty string when a `tool_use` block opens, appends each `partial_json` fragment from `input_json_delta` events, and parses at `content_block_stop`.

One assumption in her code does expire. Without the field, the API buffers and validates each parameter value before sending it. With the field, fragments go out unvalidated, so the joined string may be partial or invalid JSON. Her parse step must catch that failure instead of trusting the result.